**Zoom GraphQL API: beta status**

The Zoom GraphQL API is a beta product, according to the GraphQL reference in the Zoom plugin, a partner-built plugin in Anthropic's knowledge-work-plugins repository. Using it requires signing up first, and the reference gives the beta signup page as https://beta.zoom.us/key/GRAPHQL. Coverage is incomplete during the beta: the reference warns that not all of Zoom's REST endpoints are available in GraphQL yet.